# Four mistaken beliefs about the Claude Compliance API

**"A successful response means my poller is up to date."** Not while `has_more` is `true`. When a client reads the Activity Feed with `before_id`, it receives the page adjacent to that cursor (the saved position) and advances toward the present one page per request. Whatever lies between the response's `first_id` and now is newer and still unread. Finish the loop, and persist the cursor only after `has_more` turns `false`.

**"Email is the natural key for matching users in my SIEM."** In a security information and event management (SIEM) system, join primarily on `user_id`. It is opaque, stable, and consistent across all Compliance API endpoints and activity payloads, and it stays fixed when a user's email or display name changes. `email_address` offers no such stability.

**"No `compliance_api_accessed` activities means nobody queried compliance data."** Most Compliance API calls emit this activity type, but some calls leave nothing in the feed, even successful ones. The records are still worth ingesting, because they show who queried and when. Filter with `activity_types[]=compliance_api_accessed`; on activities whose `actor.type` is `api_actor`, `actor.api_key_id` identifies the Compliance Access Key or Admin API key involved.

**"Local session transcripts always last 6 years."** Six years is only the default for these transcripts of sessions on users' machines. A finite custom conversation retention period set by the organization replaces it, even when shorter, and organizations with HIPAA readiness enabled get 30 days. Extending a custom period later brings no expired transcript back, so export any transcript that must outlast the period before it expires.